Turning on the new thread-based Projects (public beta) for a Team or Enterprise organization doesn't take away the projects members already have in claude.ai chat and Cowork. Members who want to move one to the new version can upgrade it from its page if they created it, although some, such as shared ones and archived ones, aren't eligible. These older projects, which have conversations and reference files but no threads, are called classic projects.